**Halfway through a tutoring chat, I tighten the `system` prompt to make Claude's answers shorter. The Python SDK's thread helper rejects that turn. Is there a setter I'm missing?**

No, the refusal is deliberate. Message threads (a beta feature of the Messages API) keep the conversation on the server so that each request carries only new messages, and `system` and `tools` belong to the create request alone. Once a thread has a response, the helper refuses any turn that changes either one.

You have two supported routes: start a new thread from the helper's `params` with the new prompt, or call `fork` and then `update` the fork before it sends its first turn. Both send the full conversation in a new create request. If the history holds `thinking` blocks, that request can return a 400 on models such as Claude Opus 5.6.